Lena's 3D-rendering server gets status checks ten times a second from an impatient Model Context Protocol (MCP) client, although a render takes minutes. She has been emailing client authors to ask them to slow down.

SEP-1686 (Tasks, created 2025-10-20) lets the server make that suggestion inside the protocol. A task is a pollable record of a request, checked with `tasks/get`. The receiver may add `pollFrequency`, a value in milliseconds, to its `tasks/get` response. These fields in `result` suggest a check every five seconds:

```json
"taskId": "786512e2-9e0d-44bd-8f29-789f320fe840",
"keepAlive": 30000,
"pollFrequency": 5000,
"status": "working"
```

The field is optional for Lena's server. The requestor, meaning the client that polls, should respect the value when it is provided.

This is the design of the experimental tasks feature in the `2025-11-25` specification, kept as a historical record. Tasks move to the `io.modelcontextprotocol/tasks` extension (SEP-2663) in the draft specification.